Batch triage is the mode of the privacy-legal use-case-triage skill (Anthropic's claude-for-legal repository) for when a user presents a feature list, roadmap or backlog. Claude is told to start with a summary table whose columns are number, activity, classification, and key condition or blocker. The classifications are 🟢 Proceed, 🟡 PIA required (Privacy Impact Assessment), 🟠 DPIA mandatory (data protection impact assessment) and 🔴 Stop. After the table, Claude expands each entry that was not classified PROCEED.